**`EnvironmentWorker` and the occupied-path refusal**

`EnvironmentWorker`, the worker class in Anthropic's Python, TypeScript and Go SDKs for self-hosted Claude Managed Agents, refuses a work item when anything already exists at a memory store's mount path. That path sits under `/mnt/memory/` and comes from the store's name, so every session attaching the store needs the identical location. Two such sessions therefore can't be mounted on one host at the same time. Giving each session its own sandbox is the remedy, and an orchestrator that starts a fresh container per claimed work item already does this.